**Where Claude for Desktop keeps its MCP server settings**

To tell Claude for Desktop about a Model Context Protocol (MCP) server, you edit one JSON file in a text editor, creating it first when it is missing. On Linux it lives in `~/.config/Claude/`, on macOS in `~/Library/Application Support/Claude/`, and on Windows in `$env:AppData\Claude\` as written in PowerShell. On all three systems its name is `claude_desktop_config.json`. These VS Code commands open it on Linux and Windows:

```bash
code ~/.config/Claude/claude_desktop_config.json
```

```powershell
code $env:AppData\Claude\claude_desktop_config.json
```